**Supplying missing context to a capable agent**

An AI agent can be highly capable and still fall short on real work when it does not know how a given company, team or user does things. One remedy is to put that procedural knowledge and specific context into folders that are portable and kept under version control, which the agent pulls in on demand. Folders of this kind, each containing a `SKILL.md` file, are Agent Skills.